A developer at a logistics firm built an agent that looks up shipment histories for several drivers. The first request was small, but the next one was many times larger, although she had changed nothing in her prompt.

The Claude Cookbook tutorial on Programmatic Tool Calling (PTC), published November 24, 2025, records the same jump in a run that uses regular tool calling with claude-sonnet-4-6. The response that requested eight `get_expenses` calls had 2,473 input tokens. The next response had 51,744. That mock tool returns every expense line item for an employee in a quarter, which can be several hundred records with extensive metadata.

PTC fits her case. With it, Claude writes code that calls the tools inside the Code Execution environment and drops irrelevant data before it reaches the context window. The tutorial requires Python 3.11 or higher, an Anthropic API key and Anthropic Python SDK >= 0.72.